Configuration stored in the home directory, rather than in a project, reaches a Claude Agent SDK agent through one setting source. That covers subagents in `~/.claude/agents/`, commands in `~/.claude/commands/`, skills in `~/.claude/skills/`, and the `settings.json`, CLAUDE.md, and `rules/*.md` files in `~/.claude/`. The source that loads them is `"user"`, listed in the TypeScript option `settingSources` or the Python option `setting_sources`.

```typescript
options: { settingSources: ["user"] }
```